Someone who wants to know who currently belongs to the group working on Model Context Protocol (MCP) transport bindings should look on GitHub. The list is kept in the working group's own repository, `modelcontextprotocol/transports-wg`, inside the file `GOVERNANCE.md` under the Members heading. That list is the membership roster of the MCP Transports Working Group, and the group's charter points to it for the current WG Members.